"Working with the API" is the module that follows the course introduction in the Claude Academy course "Claude with Amazon Bedrock". Its lessons begin with accessing the API and making a request, then cover multi-turn conversations and system prompts. The remaining lessons deal with temperature, streaming, controlling model output and structured data. A quiz on working with the API ends the module.